**We have a connection pooler in front of Postgres. Will it matter during the restore?**

*Preparing to restore self-hosted Claude Managed Agents on Kubernetes and trying to spot trouble early.*

It can matter at the swap, where an administrator connected to the `postgres` database runs these renames:

```sql
ALTER DATABASE <database> RENAME TO <database>_upgraded;
ALTER DATABASE <database>_restored RENAME TO <database>;
```

A statement can fail if the database it renames is in use, and a pooler's connections are one example of what keeps it in use. Look in `pg_stat_activity` for the open connections and close them. After that, rerun each statement that failed. If the first rename went through and only the second was refused, the second is the one to repeat.